Callable middleware and class-based middleware are the two forms that the Anthropic PHP SDK accepts in its `middleware` request option. The callable form receives the request and `$next`, which runs the rest of the chain and sends the request. The class form implements `Anthropic\Middleware`, and its `handle()` method has that same signature. Both forms run around every HTTP request the client sends. This is the callable form:

```php
use Psr\Http\Message\RequestInterface;
use Psr\Http\Message\ResponseInterface;

$passThrough = function (RequestInterface $request, \Closure $next): ResponseInterface {
    return $next($request);
};

$client = new Client(requestOptions: ['middleware' => [$passThrough]]);
```